A startup founder spots a visual glitch in her product and has only a screenshot to show for it. She wonders how fast a picture can become a shipped fix. One timed example comes from Firecrawl, which uses Claude Tag, Anthropic's agent for team channels. On September 15, cofounder Eric Ciarla posted a screenshot in the #ai-engineers Slack channel showing divider lines spilling into Firecrawl's navigation, and he tagged @Claude. Claude traced the problem to four settings cards. A pull request, meaning a proposed code change, was up 9 minutes 30 seconds later with 127 unit tests passing. Ciarla reviewed and merged the fix less than 18 minutes after posting the screenshot, according to Anthropic's case study.